**How do teams review changes to an agent's definition?**

*We'd like edits to our Claude Managed Agents setup to go through pull requests. Our backend is Rust. Is there a recommended workflow, or does everyone just call the create methods?*

The recommended workflow suits pull requests well. Define your agents and environments as files, keep those files in version control, and sync them with the `ant apply` CLI command. Creating them in code is the fallback for when you must. In that case, call the beta methods `client.beta().agents().create(...)` and `client.beta().environments().create(...)` during setup and store the IDs they return. Agents are persistent, so the rest of your Rust code refers to an existing agent by its ID.